**I assumed the Redis address in the Zoom plugin's S2S OAuth example is hard-coded and I'd have to edit the file. Is that so?**

No, the address comes from the `REDIS_URL` environment variable when it is set. In the Server-to-Server OAuth with Redis example from the Zoom plugin (a partner-built Claude plugin in Anthropic's knowledge-work-plugins repository), `configs/redis.js` only falls back to a placeholder URL on port 6379 if that variable is missing:

```javascript
const redis = require('redis');

const client = redis.createClient({
  url: process.env.REDIS_URL || 'redis://YOUR_REDIS_HOST:6379'
});

client.on('error', (err) => console.error('Redis error:', err));
client.on('connect', () => console.log('Connected to Redis'));

module.exports = client;
```

The file also logs the `error` and `connect` events and exports the client so that the middleware and the main app can share it.